`scripts/run_demo.py` starts a vertical demo in Anthropic's anthropics/commerce-agents repository. Given the argument `telecom`, it brings up the ACME Mobile API on port 8002 and the storefront on port 3002. The `--merchant` flag pairs the API with the merchant portal on port 3102, and `--all` runs both web apps over one API.

```bash
python scripts/run_demo.py telecom               # API :8002 + storefront :3002
python scripts/run_demo.py telecom --merchant     # API :8002 + portal :3102
python scripts/run_demo.py telecom --all          # both web apps over one API
```